Looking at outgoing requests from a solar-installation quoting agent, a developer sees text in front of each model ID that the agent's definition never contained: `us.anthropic.`. Their Amazon Bedrock setup calls for a different lead-in, and they consider rewriting the IDs in every agent.

The self-hosted Claude Managed Agents server adds that text, and one setting changes it. `inference.model_id_prefix` (`CMA_INFERENCE__MODEL_ID_PREFIX`) is what the server puts before each model ID, and it applies only to the `bedrock` provider. Its default is `us.anthropic.`. With `inference.api: messages`, which selects the Claude in Amazon Bedrock (`bedrock-mantle`) endpoint, the default is `anthropic.` instead.

```yaml
inference:
  provider: bedrock
  model_id_prefix: <your-prefix>
```

For a model whose provider ID follows no shared prefix, `inference.model_id_overrides` maps a model ID to the exact ID that the provider expects.